After each shift, a factory's maintenance-troubleshooting agent should hand the next crew a compressed history instead of hundreds of diagnostic messages. The engineers want a Mythos model and have accounts on both Google Cloud and Microsoft Foundry.

On-demand compaction suits a shift change because the application decides when Claude summarizes. It is a Messages API beta that takes the `compaction` parameter and the `compact-2026-09-04` beta header. Images inside the summarized messages are gone once the summary block replaces them, so machine photos that are still needed must be sent again.

Three Mythos models are listed on Claude Models on Google Cloud (Anthropic managed), Claude Models on Google Cloud (Google managed) and Microsoft Foundry (hosted on Anthropic): Claude Mythos 5.2, Claude Mythos 5.1 and Claude Mythos 5. Claude Mythos Preview is absent from those three offerings. Microsoft Foundry (hosted on Azure) lists no Mythos model at all.